**Auto mode allow rules in Claude Tag**

Auto mode allow rules are a Claude Tag setting that pre-approves actions in a scope's sessions. The actions they cover are ones that Claude's permission checker would otherwise flag or stop. Rules belong to a scope, which is a Slack channel, a workspace, or the whole organization. They are among the admin controls at `claude.ai/admin-settings/claude-tag`, most of which require the Owner role or, on the Enterprise plan, the **Claude Tag Admin** permission.